A consultant on a tight deadline fears that Claude will keep reworking one stubborn diagram all night and never return the deck. The pitch-deck skill in Anthropic's anthropics/financial-services repository limits its validate-and-fix loop to three cycles. In cycle 1, Claude fixes all identified issues and re-validates. In cycle 2, it fixes the remaining issues and re-validates. In cycle 3, if issues persist, it documents them and escalates to the user. The skill says not to cycle indefinitely, because some issues, such as font rendering and complex shape alignment, may require manual intervention in PowerPoint.

If issues remain after three cycles, Claude lists each unresolved issue with its slide number and description, explains what was attempted, and delivers the file with this disclaimer: "The following issues could not be resolved automatically: [list]. Manual review required."